# How to open Safari Web Inspector on the Claude Office add-in (macOS)

The Claude Office add-in runs inside an embedded WebView in an Office task pane, with no address bar and no built-in F12. To see its console and network traffic on a Mac, you attach Safari Web Inspector. The debug command in Anthropic's `claude-for-msft-365-install` plugin breaks the setup into three "gates" and warns that gate 3 is the one everyone misses.

**Step 1: turn on Office developer extras (gate 1).** Quit the Office app before doing anything else, then run:

```bash
defaults write com.microsoft.Excel OfficeWebAddinDeveloperExtras -bool true
defaults write com.microsoft.Powerpoint OfficeWebAddinDeveloperExtras -bool true
defaults write com.microsoft.Word OfficeWebAddinDeveloperExtras -bool true
```

After this, right-clicking inside the task pane offers **Inspect Element**.

**Step 2: show Safari's Develop menu (gate 2).** Open Safari → Settings → Advanced and check *Show features for web developers*.

**Step 3: allow Terminal as a developer tool (gate 3, macOS Sonoma and later).** Go to System Settings → Privacy & Security → Developer Tools and switch **Terminal** on. If you skip this, the Develop menu reports *"No Inspectable Applications"* even though steps 1 and 2 are done.

**Step 4: attach.** Open the add-in's task pane; launching the Office app alone is not enough for it to be listed under Safari's Develop menu. Then use either route:

- Right-click inside the task pane and choose **Inspect Element**.
- In Safari, open Develop → *[your machine name]* and find the add-in host. In production the host is `pivot.claude.ai`; otherwise it is the domain you configured.